A path reference in an `ant apply` project (`ant` CLI 1.30.0 or later) is a relative path written where the Claude API expects another resource's ID. The command creates the resources in dependency order and fills in the real IDs. In this line from a deployment file, the path is sent as the environment's ID:

```yaml
environment_id: ../environments/cloud.yaml
```

Two locations have a higher requirement: a path under `multiagent.subagents.predefined_agents` or `multiagent.workflows.predefined_agents` needs CLI version 1.40.0 or later.